**Building a history view for each sale in progress**

Omar is an analyst at a solar installer. He wants a small tool that lists sales in progress, opens one, shows what has happened on it, and removes an entry that was logged by mistake.

Four current Deals endpoints in the Zoom Revenue Accelerator API, on `https://api.zoom.us/v2`, cover those steps:

```
GET    /zra/deals                      listAllDeals
GET    /zra/deals/{dealId}             getDealDetail
GET    /zra/deals/{dealId}/activities  geAllActivitiesFromDeal
DELETE /zra/deals/{dealId}/activities  DeleteActivityFromDeal
```

In order, they list deals, get deal information, get deal activities, and delete an activity from the deal. The right column shows operation IDs, the names in Zoom's OpenAPI document. The third is spelled `geAllActivitiesFromDeal`, with no "t" after "ge", in the Revenue Accelerator reference of the Zoom plugin in `anthropics/knowledge-work-plugins`. The similar `/iq/deals` paths are deprecated.